Stop paying for other AI tools and standardize on the Claude team plan: that was the request made to everyone on a 16-person team when their company switched to Claude. COO Jake Brereton recounted it in an Anthropic case study, which says Claude has since become central to daily operations at the company, the software maker LaunchNotes.